State, next steps and learnings are the items one built-in prompt asks Claude to record when the Messages API condenses a long conversation. That prompt also tells the model the raw history may be inaccessible later because the summary will replace it. Wording varies by model, yet all versions share two requests: include the information needed to carry the task into a future context window, and wrap it in `<summary></summary>` tags. This is the default summarization prompt of beta threshold compaction (header `compact-2026-01-12`), used when the `compact_20260112` edit has no `instructions`.